**Reusing Okta or Entra ID groups in Claude Enterprise**

An organization that already keeps its teams in Okta, Entra ID, or another identity provider can bring those groups into Claude Enterprise and use them for role-based permissions. Doing so doesn't rule out building other groups by hand in Claude, since manual and synced groups can be used at the same time. The prerequisite for using identity provider groups is a configured SCIM directory sync.